Joining a Zoom meeting with no user interface, capturing or sending its audio and video streams, and automating meeting integrations on a server so that they scale are the three design goals that the Zoom plugin for Claude assigns to one SDK. Its Linux guide labels them "Headless meeting bots", "Raw media access" and "Server-side automation". The SDK in question is the Zoom Meeting SDK for Linux, which the guide describes as native C++.